Early feedback and testing are why some Claude API functionality is available in beta before its general release. A Java application using the Anthropic Java SDK opts in with two steps. First, it makes the call through the client's `beta()` method, which gives access to most, though not necessarily all, beta API features. Second, it switches on the specific feature by supplying the matching beta header to `.addBeta()` on the message parameters builder.

```java
MessageCreateParams.builder()
    .addBeta(AnthropicBeta.CONTEXT_MANAGEMENT_2025_06_27); // header for context editing
```